Letting the Claude API retry a refused request inside the same call is called server-side fallback, a beta feature, and it doesn't work on Claude Haiku 5.5. For that model, a request declined by a safety classifier has to be retried from the application's side: through the SDK's client-side fallback, also in beta, or through custom retry code. Custom retries normally redeem fallback credit to skip the cost of a second cache write, but Claude Haiku 5.5 refusals come with none.